While browsing the Claude Help Center, an office manager in Perth named Graham spots an article called "Report a Concern: Australian DIS Standard compliance". He is assembling a list of useful links for colleagues who use Claude, and he wants to spell out the abbreviation properly rather than guess at it.

Where Anthropic's compliance in Australia is concerned, "DIS Standard" is short for Digital Industry Standard. Graham can therefore label the entry "Digital Industry Standard (DIS Standard)". The full name also tells his colleagues what the article is for: it holds the link through which users in Australia can report concerns about whether Anthropic complies with the Digital Industry Standard.